Paint codes must be uppercase for a hardware store's mixing system, so its colour assistant on Claude Fable 5.1 fixes the case in each tool call's arguments. It edits them in place, and the corrected version goes back to Claude in the history.

Under preserved thinking on the Claude API, replayed `thinking` blocks are verified against an unchanged conversation, and a `tool_use` block is part of that conversation. Re-encoding or normalizing `tool_use.input` on replay is diagnosed as `tool_use_rewritten` (kind `blocks_modified`).

Normalize a copy for execution only, as in this Python:

```python
import copy

args = copy.deepcopy(block["input"])   # block: the tool_use block as received
args["code"] = args["code"].upper()
result = mix_paint(**args)             # the app's own function
```

`block` stays untouched and is echoed exactly as received. Calling `to_dict` on tool calls deserves the same suspicion as an explicit normalizer.